A contracts manager in Dublin has two systems on her list. A contractor built one for her employer, which sells it to EU customers under its own brand. Staff use the other, bought from a vendor, for daily work. She isn't sure how to label either.

When a user is unsure, the ai-governance-legal plugin's cold-start-interview skill (Anthropic's claude-for-legal repository) walks through the EU AI Act roles. As the skill explains them, a **provider** develops an AI system, or has it developed, and places it on the EU market or puts it into service under its own name or trademark. A **deployer** uses an AI system under its own authority, not for personal non-professional use; the skill calls this the most common role inside companies. By those descriptions, the branded system points to provider and the purchased one to deployer.